Existing Claude Code users who had never chosen an effort level by hand were to be moved to a new default automatically, Anthropic announced on April 16, 2026, while keeping the ability to change the setting themselves. The new level was placed above `high` and below `max`, to allow finer control over how reasoning trades against latency on hard problems. It is called `xhigh`, and Anthropic made it the default for Claude Opus 4.7 because it believed it the best setting for most coding tasks.